Fixing a typo or a broken link in an existing MCP (Model Context Protocol) governance doc needs no group vote, though whoever decides it must record the rationale. Such editorial edits sit with the Leads of the Governance Working Group, who act on them autonomously. The same Leads also decide alone how meetings are scheduled and run, what goes on the group's roadmap and into review queues, and which proposals the group takes up first.